**Q: Our code isn't on github.com. We run our own GitHub instance in-house. Can we still use Claude Code with those repos?**

Yes, provided your organization is on a Team or Enterprise plan. Claude Code supports GitHub Enterprise Server (GHES), which is the self-managed, self-hosted form of GitHub. With GHES support, your organization points Claude Code at repositories that live on your own instance rather than on github.com. The integration covers cloud sessions, automated code review, and plugin marketplaces hosted on the instance. An Owner of your Claude organization connects the instance to get things started. Check the plan first, since Team and Enterprise are the plans on which GHES support is offered.